The Epilepsy Foundation's internal rollout of Claude was described by David-Alexandre Jost, its Chief Technology and Innovations Officer, as a trial to see how Claude fits for adoption across the organization. He said the IT side already had the governance to support it. His next goal was broader AI fluency. The Foundation was planning to use the courses available for nonprofits and to teach its core and development teams how to build context in Projects, share that context, and work more collaboratively rather than everyone starting from scratch.